**The Claude API now allows `role: "system"` inside `messages`, so I can put my system prompt at index 0, right?**

No. A `{"role": "system", ...}` entry in `messages` is a mid-conversation system message, available only on models that support it, and it cannot be `messages[0]`. Your opening prompt still belongs in the top-level `system` parameter. What comes directly before the entry is restricted too: it has to be either a user message or an `assistant` message that ends in server-tool use. An ordinary assistant reply does not qualify. This ordering, shown as a Python list, is valid because a user message precedes the system entry:

```python
messages=[
    {"role": "user", "content": "How do I read a JSON file?"},
    {"role": "system", "content": "Terse mode enabled - keep responses under 40 words."},
]
```